**Feature datasheet: async tools, Claude Managed Agents**

**Purpose.** The agent can carry on with other work and respond to messages while its tool calls run. Without the feature, an ordinary tool call holds the agent up until its result comes back.

**Maturity.** The feature is in beta on select models. It requires the beta header `managed-agents-2026-04-01`. A beta header is the mechanism by which Claude Platform gives access to new model capabilities and experimental features that haven't yet joined the standard API.

**Models.** On the Claude API and on Claude Models on Google Cloud (Anthropic managed), 14 models from five families are listed:

* One Haiku model: Claude Haiku 5.5.
* Three Sonnet models: Claude Sonnet 5, 5.5 and 5.6.
* Three Fable models: Claude Fable 5, 5.1 and 5.2.
* Three Mythos models: Claude Mythos 5, 5.1 and 5.2.
* Four Opus models: Claude Opus 4.8, 5, 5.5 and 5.6.

Claude Platform on AWS also offers the beta, with a shorter list that leaves out the Mythos family.

**Zero data retention (ZDR).** The status is "Not eligible", and self-hosted Managed Agents under Legacy ZDR is the only exception.

**HIPAA.** The status is "Not eligible". It isn't particular to async tools, because it extends to every sub-feature of Managed Agents. Any workload that must be HIPAA eligible therefore can't be built on async tools.

**Endpoints covered by these data terms.** The applicable endpoints are `/v1/sessions`, `/v1/environments` and `/v1/agents`.